**Worked example: an invoice extractor whose Claude traffic runs on Amazon Bedrock**

A finance team sends scanned invoices to Claude through Amazon Bedrock and wants to know where its tokens go. Anthropic's Usage and Cost Analytics API reports token and dollar usage for an organization, but it does not list Bedrock, Vertex AI or Microsoft Foundry traffic, so coverage cannot be assumed. The team confirms that its calls appear in no organization whose reports it can read. Alongside any logged `usage` objects and Bedrock's own billing view, it builds an estimate from the code that assembles each request. That reading would be needed even with full reports, because structural facts about a request appear in no usage report.

The engineer records four findings.

1. **Prefix.** She sizes the system prompt and the tool schemas, then searches both for dynamic values. The system prompt ends with an interpolated request ID, which goes on the list.
2. **Media.** Every invoice PDF and photographed receipt enters the context at full size.
3. **Output.** She notes the configured `max_tokens` and compares it with the length of the visible responses, which are a few extracted fields.
4. **Latency tolerance.** Invoices arrive all day, and staff review the results the next morning. Nobody waits on an individual response, so the work is a candidate for batch processing.

The fourth finding is not yet a recommendation. Which Claude features are available on Bedrock, Vertex or Foundry changes across releases, so she looks up current platform availability before proposing batching for this deployment. Questions about whether the chosen model accepts `effort`, and at which levels, get the same treatment: a lookup in current documentation or the live Models API.